**Sending gateway inference to Google Cloud's Agent Platform**

To serve Claude models from Google Cloud's Agent Platform through a Claude apps gateway, name a region and a Google Cloud project and give the gateway Google credentials. Application Default Credentials are the preferred choice and are selected by an empty `auth` block, while a service account key file is the other option. The provider name for this upstream (an inference destination) in `gateway.yaml` is `vertex`.

```yaml
upstreams:
  - provider: vertex
    region: us-east5
    project_id: example-prod
    auth: {}    # preferred: Application Default Credentials
    # OR a service account key file:
    # auth: { service_account_json: /secrets/sa.json }
```